**How to correct a tool description while a conversation is still running**

Situation: your application talks to Claude Sonnet 5.5, and you have fixed a misleading description on a tool called `lookup_order`. Some conversations began with the old text. Preserved thinking binds every `thinking` block to the `tools` that were present when it was written, so swapping the text in place invalidates earlier reasoning.

1. **Check which betas your platform offers.** Platforms that carry these betas use identical names for them, but not every platform carries each one. The page for each beta lists where it is available.
2. **If you have `inline-tools-2026-09-15`,** send the changed definition by value.
3. **If you lack it, freeze the text.** Store each tool's definition when the conversation starts and replay that copy until the conversation ends. The description is stale but the thinking remains valid. This is the recommended path without that beta.
4. **Do not expect `tool_addition` to patch the description.** Under the `mid-conversation-tool-changes-2026-07-01` beta it works by reference and cannot say "same tool, new wording". Connectors whose tool list differs after a reconnect have no natural append-only form either.
5. **Know the rename route.** A strictly append-only sequence exists under that beta: declare `lookup_order_v2` with `defer_loading: true`, announce it through `tool_addition`, and withdraw `lookup_order` through `tool_removal`. Freezing is simpler.
6. **Plan for platforms without the check's controls.** The controls include the field that takes `drop_block` (discard invalid blocks) or `error` (fail the request). Where they are not offered, you cannot run the opt-in test. If the check returns a 400, strip the thinking and retry, then record the strip and persist it.